**Deleting an SSH remote session in the app**

Deleting an SSH remote session inside Claude Desktop on third-party (3P) does not remove that session's transcript from the remote host. The transcript stays in `~/.claude/projects/` in the SSH user's home directory on that host until someone deletes it there as a separate step.